# Platform by platform: where the Claude Code link handler lives and which terminal it opens

Claude Code's deep links are `claude-cli://` URLs. The operating system sends each one to a handler that Claude Code has registered, and the handler starts Claude Code in a terminal emulator it detects. On every platform the registration is written at the user level only.

**Where is the handler on a Mac, and what opens?**
It is `~/Applications/Claude Code URL Handler.app`. The terminal of your latest interactive session is remembered and reused, with support for Terminal.app, iTerm2, Ghostty, kitty, Alacritty and WezTerm.

**What about Linux?**
A file named `claude-code-url-handler.desktop` goes under `$XDG_DATA_HOME/applications`, which defaults to `~/.local/share/applications`. The choice of terminal starts with the `$TERMINAL` environment variable, moves on to `x-terminal-emulator`, and ends with a list of common emulators. To see the outcome from a shell, use `xdg-open`, supplied by most desktop environments, which forwards the URL to the registered handler:

```bash
xdg-open "claude-cli://open?repo=acme/payments&q=review%20open%20PRs"
```

**And Windows?**
The entry is `HKEY_CURRENT_USER\Software\Classes\claude-cli`. Windows Terminal is preferred, PowerShell is next, and `cmd.exe` is last.

**Can registration be prevented?**
Yes. Setting `disableDeepLinkRegistration` to `"disable"` in `settings.json` stops Claude Code from registering the handler. Placing the same value in managed settings enforces it for a whole organization, and users cannot turn registration back on. Only `claude-cli://` links are covered by this setting.